To see which credentials a Claude Tag Bundle holds, send a GET request to `/v1/organizations/claude_tag/bundles/{bundle_id}/credentials`. The most recently created credential comes first, because results are sorted newest first by `created_at`. Secrets stay out of the response. In Anthropic's beta organization API, this operation is called List Bundle Credentials.